`/tunnel-client doctor` reports how the tunnel client of a Claude Enterprise MCP tunnel stack connects to Anthropic. On a network that sends outbound traffic through an HTTP forward proxy, this report is the evidence that the client goes through the proxy instead of connecting directly. On Docker Compose, run it from the deployment directory:

```bash
docker compose exec tunnel-client /tunnel-client doctor --config /etc/tunnel-client/config.yaml
```

The output contains `path` and `auth` lines for two `relay.anthropic.com` hostnames, and a passing result names the forward proxy for both.